Claude for Apple Watch, which lets people talk with Anthropic's Claude from their wrist, is included in Enterprise plans but was off by default for them at launch. An owner can turn it on. Anthropic's announcement states this default for Enterprise only, although the app is also offered on the Free, Pro, Max, Ultra, and Team plans.